**We review Claude Enterprise spend once a month, but we're about to turn on Claude Code for another group and our budget is already tight. Should we stick with monthly?**

Tighten it for now. Monthly is the normal starting cadence, but Claude Enterprise spend deserves a weekly or biweekly look whenever the picture is still forming. Typical cases are the first months of a rollout, a new surface or group coming online, and a budget with no headroom. Your situation matches the last two: a group is picking up Claude Code, and there's little room to absorb a surprise. The faster rhythm doesn't have to be permanent. When your reviews start turning up fewer things to change and the need for adjustments levels off, lengthen the interval again.